A travel agency's identity provider issues tokens for many destinations: the payments system, the search cluster and an itinerary writer that uses the Claude API. The developer wants only tokens meant for the last purpose to be accepted, and notices that some tokens list several recipients.

Workload Identity Federation (WIF), which exchanges a JWT for an Anthropic access token, handles this with the `audience` matcher in a federation rule's `match` block. It is a string, and the JWT `aud` claim must contain that exact string. When `aud` is an array, any one element that matches exactly satisfies the check, so multi-recipient tokens work without special handling.

The developer decodes a token intended for the itinerary writer and copies its `aud` value into `audience` exactly. This matcher cannot stand alone: the block also needs at least one of `subject_prefix`, `claims` or `condition`, and the JWT must satisfy all populated matchers.